**Case study: a security team links a Google Cloud project**

Tomasz leads an in-house security group whose Anthropic organization has the Cyber Verification Program. His analysts use Claude for coding help and for analyzing their own data, and their work lives in one Google Cloud project that he wants to link.

He signs in to Anthropic's Verification Portal, confirms that the sidebar shows the organization that has the program, and clicks **Link account**. The form wants the project ID rather than the project number, so he enters the ID. The project owner runs the setup that the portal displays, which gives Anthropic read-only access to the project's basic details and its IAM policy, and Tomasz clicks **I've granted access**.

The portal then asks what the project is used for, a question that it can put to AWS accounts and Google Cloud projects. His choice is **Internal use**, defined as assistants, coding help, or data analysis for you or your team, because nobody outside the company uses what runs in this project.

Next he clicks **Verify**. Once the portal reports that the project is linked, he works through the remaining prompts and clicks **Done**, which takes him to the account's page. The status there reads **Linked**.

The entry looks unfamiliar at first, because it doesn't show the ID that he typed. Nothing went wrong: the portal identifies a Google Cloud project by its project number.

His last task is specific to the program. For the Cyber Verification Program, an AWS account or a Google Cloud project needs program access turned on after it's linked, so Tomasz does that for the project.